**De-fluffing comes before applying**

De-fluffing is the edit that a proposed change receives just before the `/claude-api hillclimb` loop writes it into a Claude-powered app's files. Three things are cut: platitudes, restatements of default behavior, and advice with no operational content, such as "be careful" or "think step by step". The pass is repeated in every round, because this kind of text builds up one reasonable-sounding sentence at a time.